**Worked example: overlapping filesystem rules in srt on Windows**

Consider this configuration for Anthropic Sandbox Runtime (srt), whose Windows support is alpha:

```json
{
  "filesystem": {
    "denyRead": ["C:\\data"],
    "allowRead": ["C:\\data\\public"],
    "allowWrite": ["C:\\work", "C:\\work\\locked\\out"],
    "denyWrite": ["C:\\work\\locked"]
  }
}
```

srt turns each entry into ACEs (NTFS access control entries), and the lists rank as on the other platforms.

**`C:\work`.** It receives an inheriting `MODIFY` ALLOW ACE, meaning `READ|WRITE|EXECUTE|DELETE`, so the process can create, change and delete files there. `FILE_DELETE_CHILD` is withheld as defense-in-depth for the denies, not to guard the tree root.

**`C:\work\locked`.** It receives an inheriting DENY, and its parent `C:\work` receives an inheriting `FILE_DELETE_CHILD` DENY. Combined with the withheld right, this keeps the process from renaming or deleting `locked` via the parent directory.

**`C:\work\locked\out`.** An `allowWrite` at or beneath a `denyWrite` path grants `READ|EXECUTE` only, so this entry gives no write access.

**`C:\data\public`.** It receives an inheriting `READ|EXECUTE` ALLOW ACE. ACEs set on an object come before those it inherits, so the folder is readable although `C:\data` is denied.

Two further rules would apply if the setup grew. An `allowRead` or `allowWrite` at or beneath a `credentials.files` entry grants nothing. A deny that one command brings in its `customConfig` ranks the same way against the session's grants.

Spelling an entry as `c:\WORK\locked\out`, or reaching that folder through a link, a junction or an 8.3 name, would change nothing, since srt decides "beneath" on paths as they resolve on disk. A UNC path is compared as spelled, whatever its case.